**Q: Clients always ask me why their portfolio moved, not just how much. Does Anthropic's client-review skill help with the why?**

It does, through the performance attribution in its Portfolio Performance step. The client-review skill, found in the meeting-prep-agent plugin of the anthropics/financial-services GitHub repository, asks Claude to cover three points. The first is which asset classes or positions drove returns. The second is the top 3 contributors and the top 3 detractors, meaning the biggest help and the biggest drag on results. The third is whether any single position had an outsized impact. The attribution accompanies a table of portfolio return, benchmark return and alpha.